# Escalation guide: when linking needs your Anthropic account team

Many linking problems in Anthropic's Verification Portal for Claude Platform can be fixed in the portal or in your cloud. The four cases below show where self-service ends.

**Profile sharing has stalled.** After an account links, Anthropic shares your existing user profiles with it. **In progress** means that the sharing is still running, so wait rather than escalate. **Taking longer than expected** means that it has stalled, although the account is linked. Contact the account team or Anthropic support if that status persists.

**A Google Cloud policy accepts only whole organizations.** A setup command that reports “do not belong to a permitted customer” or “not in permitted organization” goes first to your Google Cloud organization admins. They let the project grant a role to Anthropic's verifier service account, whose name is in the command, and you rerun the command. The account team comes in when the policy can allow only entire organizations, because they provide the ID to allow.

**An Azure subscription is verified but unlinked, and your customers use Claude through your product.** Go to the account team without another linking attempt, whichever message appeared. Keep the Azure setup unchanged, as you would for any subscription in this state, because access has been verified.

**Azure reports “No Claude usage found in Microsoft Foundry for this subscription”.** If your own customers don't use Claude through your product, begin by checking that you use Claude in this subscription. A subscription with no Claude model deployed is yours to fix: deploy a model and link again. A subscription that already has one deployed is a case for the account team.